The macOS Video SDK overview is a platform skill in the partner-built Zoom plugin for Claude, kept in the anthropics/knowledge-work-plugins GitHub repository at `partner-built/zoom-plugin/skills/video-sdk/macos/macos.md`. The skill states three purposes. It is for building custom macOS desktop video experiences, for managing richer desktop device, windowing and render scenarios, and for integrating session controls with native app architectures. The Zoom plugin as a whole helps with planning, building and debugging Zoom integrations, and this file covers the macOS platform of the Zoom Video SDK.